**My base URL changed after calling `with_options()` in Python**

*The original client was built from a profile that defined a base URL and some headers. I passed an `api_key` to `with_options()` and those vanished. Bug?*

It's the intended behavior in the Python `anthropic` SDK v2. A credential passed to `copy()` or `with_options()` replaces the client's own, regardless of which kind either one is, so your key took the place of the profile. A base URL and headers that came from the old credential's config or profile leave with it, and the new credential's are used.

A base URL that you passed yourself is treated differently: it stays through the swap. Pass it explicitly if the copy should keep using it.